**What's the risk in enabling web search only from turn five onward, once the user asks about current events? Claude API, caching on.**

There are two. The first is cache loss: toggling web search on or off invalidates the system and messages caches, which are the two later levels of the `tools` → `system` → `messages` prefix hierarchy. Toggling citations has the same effect.

The second applies on models with preserved thinking. Adding the web search tool counts as editing the tools, which invalidates the thinking blocks after the edit. If your request sends those blocks back, it can fail with a 400 error. You avoid the error by appending a message to change tools rather than editing the existing ones.